Faster, more confident AI deployment across highly regulated and sensitive client engagements is what KPMG's Todd Lohr anticipated in an interview dated November 23, 2026, once safeguards are built in for regulated or highly sensitive data. He pointed to KPMG being able to keep data in cloud infrastructure under its own control, which he said will be one of the key tenets of the architecture of Anthropic's Enterprise Frontier Safeguards.